**I assumed Anthropic can see everything it grades in Security posture. So what's the point of "manual" controls?**

Anthropic cannot read every setting that it recommends. Some live outside its view, for example in another vendor's console. Manual controls in claude.ai Security posture exist for those settings, and a person decides their result in place of an automatic check. `oauth_conditional_access` is one of them.

The person's decision takes the form of an attestation, a recorded statement made on the Security posture page with one of three values: Completed (`completed`), Accepted risk (`accepted_risk`), or Failed (`control_failed`). While no attestation is in effect, a manual control's result is Not attested (`not_attested`).